**Q: Haven't hooked up my email. Can I still use outreach-composer?**

Yes, through draft-only mode. When no mail connector is available, the outreach-composer skill in Anthropic's Small Business plugin tells Claude to deliver copy formatted for pasting into your own email, and to say so without apology. The skill's sample wording is:

```
No mail connector, so these are drafts to paste into your own email. Send order
and timing are noted on each — I'll track what went out if you tell me.
```

Every message carries a plain header with its send day, so you can work through the sequence manually. Tracking depends on you in this mode: Claude offers to track what went out if you tell it.